**Can I actually block high effort levels in Claude Enterprise rather than just asking people nicely?**

Yes. Effort level is how much thinking Claude applies to a response, and higher levels use more tokens. For each role you can cap the maximum effort level its members may select, model by model, at Organization settings > Roles > select a role > Models tab. You can also set an effort cap for the whole organization, which becomes the highest level any role can allow. Watch for overlapping roles: when a member has several, the highest effort cap among them wins. Claude in Chrome and Claude Security don't support these restrictions yet.